**How to adopt an Azure Key Vault key you already own as a Claude CMEK key**

An existing key of a supported type (`oct-HSM` at 256 bits, or `RSA-HSM` or `RSA` at 3072 bits or larger) can become the customer-managed encryption key (CMEK) for Claude Platform or Claude Enterprise.

**1. Tag the key.** The organization tag comes first, because verification fails without it. `<ORGANIZATION_UUID>` is your Anthropic organization ID in lowercase, with no `org_` prefix. Copy it from the Claude Console's Organization settings page, or from **Organization settings > Organization and access** in claude.ai.

```bash
az keyvault key set-attributes \
  --vault-name <your-vault-name> \
  --name <your-key-name> \
  --ops wrapKey unwrapKey \
  --tags anthropic-org-<ORGANIZATION_UUID>=true
```

The command limits the key to `wrapKey` and `unwrapKey`. It also replaces the current version's tags, so list any you want to keep in `--tags` as `name=value`.

**2. Create Anthropic's service principal.** In Cloud Shell or the Azure CLI, run:

```bash
az ad sp create --id 8635ae1a-3e5d-44e8-a4ed-e0f614466f87
```

If it already exists, carry on. To confirm it in the portal, open **Microsoft Entra ID > Enterprise applications**, clear the default application-type filter, and search for `anthropic-cmek-client-us`.

**3. Assign the role on the key.** In the vault, select **Keys** and open the key itself rather than the vault. On its **Access control (IAM)** tab, click **Add > Add role assignment**. Choose **Key Vault Crypto Service Encryption User** under **Role**, add `anthropic-cmek-client-us` under **Members**, and click **Review + assign**.